It is a mistake to assume that a bare interrupt touches only the primary thread of a multiagent session in Claude Managed Agents. Such an interrupt halts the primary thread together with all other threads that have not been archived. A developer who wants to stop one thread and leave the rest working has to say which thread is meant, and does so by passing `session_thread_id` with the `user.interrupt` event.